When the Claude API answers a request containing earlier reasoning with a 400 error, four mistakes are worth checking. Is the last thing in the request a thinking block? Does one carry `cache_control`? Has one ended up inside a `user` message? Was a consecutive run of them changed, put in a different order, or partly removed? Each of these breaks the rules for sending thinking blocks back and produces that status code.